Porting a Claude Managed Agents call to Go from a cURL example, or from an SDK in a different language, tempts a developer to infer the Go names. That inference is unreliable. Go has its own identifiers, such as `anthropic.BetaCloudConfigParamsNetworkingUnion` and its `OfLimited` field, and names can differ between releases: `OfBetaManagedAgentsAgent` is called `OfBetaManagedAgentsAgents` in Go SDK 2.16.0 and earlier. To confirm a binding, consult the Anthropic Go SDK repository or the documentation page for the feature.